# Troubleshooting Claude Code after updating past the mid-July 2026 releases

Each entry below describes a behavior that looks like a fault but was an intended Claude Code change.

**Claude finishes work without verifying or reviewing it.**
Version 2.1.215 (July 19, 2026) stopped Claude from running the `/verify` and `/code-review` skills on its own initiative. Type `/verify` or `/code-review` yourself when you want either one.

**`/rewind` left some files untouched and reported skipped paths.**
Check whether those tracked paths are symlinks or hard links. In 2.1.216 (July 20, 2026), `/rewind` stopped restoring or deleting files through such links and began to state how many paths it skipped. Inspect the linked files yourself, since the rewind did not change them.

**`/context` shows a warning, or `/compact` shows an error.**
Both displays date from 2.1.216. The `/context` command gained an explicit warning for a conversation that exceeds the context window, and a `/compact` that fails began to appear as an error. Treat the error as a sign that the compaction did not succeed.

**`claude rc` gives a workspace-trust error in the home directory.**
Trust is never saved for the home directory. Version 2.1.214 (July 18, 2026) improved the error to say so and to suggest running from a project directory. Change into a project folder and run the command there.

**Typing `/btw` alone opens an old answer.**
The `/btw` command is for side questions. Version 2.1.212 (July 17, 2026) made the bare form, with nothing after it, reopen the side-question panel on the most recent exchange so that earlier answers can be browsed.